**How large can an MCP tool result be?**

Roughly 150,000 characters is the point where claude.ai and Claude Desktop truncate the text of an MCP tool result, while Claude Code cuts off at around 25k tokens. A developer building an interactive chat widget on an MCP server has to plan around these ceilings, since each host application enforces its own. The numbers come from `payload-budgeting.md`, a reference file of the `build-mcp-app` skill in the mcp-server-dev plugin, published in anthropics/claude-plugins-official on GitHub.